MCP tunnels' setup component, part of a research preview on Claude Platform, is packaged as a binary called `setup` inside the `mcp-proxy` image. It has subcommands such as `init` and `renew-cert`, and how it gets invoked depends on the deployment. Docker Compose users call it themselves, substituting the subcommand they want:

```bash
docker compose run --rm setup <subcommand>
```

On Kubernetes with the Helm chart, the chart's hooks and CronJobs execute it, so an operator can rely on those instead of launching it by hand.